**The JSON on the Claude Code page**

The JSON on the Enterprise Admin Console's **Claude Code** page receives the restrictions from an organization's managed settings, such as `permissions.deny`, `permissions.ask`, `deniedModels`, `deniedMcpServers`, and `sandbox.filesystem.denyRead`. Hooks and `statusLine` are copied into it too; both run commands on the developer's computer without Claude Code asking the developer first. This JSON applies to every developer, so a setting that differs by team belongs in a group's policy instead.